**Q: Once a Claude Design project is moved into Claude, it's safe for good, right? Even if nobody touches it?**

Not always. A project or design system moved from standalone Claude Design becomes an artifact, and if your organization has a retention period that covers artifacts, it can be permanently deleted when nobody opens it for that period. This holds for items that have already moved as well as ones you move from now on.

The period begins on the day of the move, and it restarts whenever someone opens or edits the artifact. Custom data retention controls are configured on Enterprise plans, so check whether your organization's retention period covers artifacts.